**`await next(e)`: acting after an event in a Claude Code mod**

`await next(e)` lets the rest of the handlers for event `e` run and waits for their result, so any code after it in a Claude Code mod hook runs after the event. The hook then returns that result. This JavaScript hook logs each tool once it has run:

```javascript
on('tool.call', async ($, e, next) => {
  const result = await next(e)
  $.ui.log(e.tool + ' finished')
  return result
})
```

Because the hook gives back what `next(e)` resolved to, Claude reads the same result that it would read without the hook.